By default, Claude in Slack does not answer in a channel shared with another organization; an Owner or Claude Tag admin has to allow it. When an ordinary channel turns into a shared one, the access bundles an admin had attached continue to apply without being removed and re-attached. The Claude Code 2.1.300 changelog lists both items for Claude Tag, and the shared channels are called Slack Connect channels.